**Test plan: verifying web restrictions for a Claude Managed Agents agent**

Scope: an agent using `web_search` and `web_fetch` from `agent_toolset_20260401`, each with `allowed_domains` (the only hosts the tool can reach) on its `configs` entry.

**Test 1: a malformed list is refused.** Submit an IP address as the first item of `allowed_domains`. Expect a 400 `invalid_request_error` whose message names the list and the zero-based index, like `allowed_domains.0: IP addresses are not supported...`. Run this against agent create, agent update, and session create or update calls that supply `tools`, since the domain list rules are enforced on each of them.

**Test 2: fetch outside the list.** Ask the agent to read a URL on an unlisted host. Expect an `agent.tool_result` event with `is_error: true` and content that names `url_not_allowed`.

**Test 3: search outside the list.** Run a query whose likely hits are on unlisted sites. Do not assert on an error, because `web_search` omits such results silently. Assert instead that every returned result comes from a listed domain.

**Test 4: organization restrictions combine with the tool's list.** With organization domain restrictions in place, search results must satisfy both the organization's list and the tool's own. For fetch, try three URLs: one the organization excludes, one the tool excludes, and one permitted URL that redirects to an excluded host. All three should return an error result, since redirect targets are checked against both lists.

**Test 5: an admin disables a tool.** Have an admin turn web fetch off on the Console's Capabilities page (`https://platform.claude.com/settings/capabilities`), whose organization settings reach into sessions. Expect the agent's fetch calls to come back as error results while the session continues running.